`remoteFileDownloads` never opens every file type for download in Claude Desktop. Under both `limited` and `all`, the app refuses a fixed list of types that an operating system can run or act on when opened, such as `.exe` and `.jar`, and it decides by the file's extension. Scripts such as `.py` and `.sh` aren't on that list. Scripts such as `.js`, `.ps1`, and `.bat` can be downloaded only under `all`, and only in Claude Desktop 19.28495.1 or later.